**We've run on Asana for years. I want to offload routine work and get every department writing goals the same way. Does Asana AI have anything for those two jobs?**

It has one feature for each, and both use Claude, according to Anthropic's customer story on Asana. For routine work there is Smart workflows built with AI Studio, which lets you build workflows with AI agents to pass off your team's busy work. For goals there is Smart goals, which helps you draft more effective goals and standardize them across your entire organization. The story says Asana's AI features are integrated into Asana's interface.